**Full install commands for a Composer project and a Cargo project**

*Writing setup scripts for two repos, one PHP and one Rust, that will both call Claude Managed Agents. Is adding the Anthropic package alone the whole install?*

For these two languages the install brings in a second dependency. On the PHP side, Composer pulls `guzzlehttp/guzzle` at `^7` together with the SDK in one command:

```bash
composer require "anthropic-ai/sdk" "guzzlehttp/guzzle:^7"
```

On the Rust side, the `anthropic` crate is joined by `tokio`, with its `macros` and `rt-multi-thread` features turned on:

```bash
cargo add anthropic
cargo add tokio --features macros,rt-multi-thread
```

The package names differ as well: Composer knows the SDK as `anthropic-ai/sdk`, while Cargo uses plain `anthropic`. Claude Managed Agents itself is in beta.